The search box in Claude's Organization settings shows which version of the menu an organization is using. Team and Enterprise plans are getting a new menu there, and the position of the box tells the two layouts apart. When it appears at the top of the page, the organization has the new menu. In the older layout, the box sits inside the menu itself.